**Re-uploaded twice, checked the ID three times, still 404.** Sorry if this is basic. My code fetches a file through the Claude API while running in a Claude Managed Agents `limited` cloud sandbox (it's a beta feature, I know). Nothing in the message mentions sandboxes, so it can't be a restriction, right?

**Answer:** It can be. The 404 on file upload and download requests is the sandbox-restriction error whose message doesn't state its cause, which is why it passes for a missing file. Stop inspecting the file for a moment and inspect the API key: find out which organization owns it. If the owner is another organization, the restriction explains the 404, and the fix is to move the upload or download call out of the sandbox.